**Adding a slash command such as /review through a plugin**

To give Claude Code a native slash command from a plugin, a developer writes a Markdown file that opens with YAML frontmatter containing a `name` and a `description`, then adds the instructions that implement the command. Auto-discovery picks up every `.md` file in the proper folder. The `plugin-structure` skill of the plugin-dev plugin illustrates this with three files that map to `/review`, `/test` and `/deploy`. The folder is `commands/`, at the plugin root:

```
commands/review.md
commands/test.md
commands/deploy.md
```